`subagents.inline_agents` controls whether a Claude Managed Agents (beta) agent can define subagents itself, and `workflows` controls whether it can start workflow runs, programs that run many agents in the background. Both default to enabled when a block that moves the agent from `coordinator` to `multiagent_20261001` omits them. Either one stays off only if the same update sets it to `{"type": "disabled"}`, as this block does for `workflows`:

```json
{
  "multiagent": {
    "type": "multiagent_20261001",
    "subagents": {
      "type": "enabled",
      "predefined_agents": [
        { "type": "agent", "id": "agent_01J8XkN5uT3vHpLqRfWdY2" }
      ]
    },
    "workflows": { "type": "disabled" }
  }
}
```

Here inline agents remain enabled. The type is unavailable on Amazon Bedrock.